**Ever since we turned off product analytics, plugins in our local Code sessions have stopped updating themselves. Those seem like unrelated things. What's the link?**

One key controls both. In Claude Desktop on third-party (3P), Claude Code requests Anthropic's list of plugins in order to update plugins automatically in local Code sessions. Setting `disableNonessentialTelemetry` to `true` keeps product analytics on the device, and it stops those plugin-list requests as well. As a result, automatic plugin updates in local Code sessions stop. The exception is a user who sets Claude Code's `FORCE_AUTOUPDATE_PLUGINS` variable, for whom the automatic updates don't stop.